A team that runs the tunnel stack for a Claude Enterprise MCP tunnel on several pods or hosts might want to compare what it has deployed against the published versions. Each such pod or host counts as a tunnel client; a tunnel allows 4 at a time, and a team should run 3 at most because a change can add one. Versions are listed along with digests in the topic named Releases.